**Server API key or OIDC token: the two credentials for self-hosted Claude Managed Agents**

The server API key is one shared key, and by default it is the only credential that a self-hosted Claude Managed Agents server accepts. An OIDC token is the second kind of credential. It is issued by your OpenID Connect identity provider to a person or a service, and the server accepts it once single sign-on is configured. Obtaining the self-hosted product in the first place is a separate matter: you request access from your Anthropic account team.